**Text the API adds that you never wrote**

Some of the system prompt in a desktop-control request comes from the Claude API itself. That generated part opens by stating that Claude has a set of functions, that these include access to a sandboxed computing environment, and that files and external resources can be reached only by invoking those functions. It is similar to the system prompt for regular tool use, and whatever you pass in `system` is honored and combined with it. Including the computer use tool in the request is what triggers this computer use-specific system prompt.